**The environment key: origin, owner, exceptions**

The environment key is the credential a worker authenticates with in a Claude Managed Agents (beta) self-hosted sandbox. A worker is the program you run to carry out the agent's bash and file tool calls. You generate the key in the Claude Console, and from then on you store and rotate it. The key is not used on Claude Platform on AWS or on Claude Models on Google Cloud (Anthropic managed), where the worker uses the platform's credentials.